Stablecoins, DEXes (decentralized exchanges), lending, and RWAs (real-world assets) are four areas for which a Claude user can pull ready-made blockchain metrics instead of running SQL. According to its listing in the Claude marketplace, the connector that provides these prepared metrics, as an alternative to its SQL querying across chains, is Allium.